Choosing the wrong destination for plan-included Claude API credits takes a support request to fix, because a Max, Ultra, or Team subscriber has no self-service way to switch the linked Claude Console organization. Picking the organization where development will happen avoids that step. Two plans can't send credits to the same Console organization, and a single plan can't be linked to several.